The activity feed of a dependency-upgrade bot is crowded with tiny check-ins. Back when the bot ran on an older model, its developer wrote a rule into the system prompt so that engineers would not stare at a silent screen during a long run:

```text
After every 3 tool calls, summarize progress
```

The bot now runs on Claude Opus 4.8, and that rule is a good candidate for deletion. Across long agentic traces, meaning extended runs of many steps and tool calls, Claude Opus 4.8 keeps the user informed with updates that are more regular and of higher quality. Scaffolding that forces interim status messages may therefore no longer be needed.

The developer should take the line out, run a few typical upgrade jobs, and read the updates. If their length or contents miss the mark, describing the wanted updates in the prompt, with examples, is the next step.